Enterprise Frontier Safeguards (EFS) has an eligibility gate during its beta on Claude Platform: an organization that Anthropic hasn't approved has to apply before it can get access. The EFS card in the Verification Portal (portal.anthropic.com) shows where the company stands. **Apply** on the card means that the application still has to be made. **View** means that the company has applied already and the next step is to wait for the decision.